**ZDR and HIPAA status of Claude for Google Workspace**

Claude for Google Workspace (beta) does not offer Zero Data Retention (ZDR). Standard retention applies to sessions in Google Docs, Sheets, and Slides, and since third-party inference such as Amazon Bedrock or Google Cloud Vertex AI is not supported, the extension has no zero-retention deployment path today. HIPAA-ready organizations are not covered either. Do not use the extension with protected health information.